Nutrition labels for a bakery chain come out of a Claude agent in a strict format. The developer's safety checks fire only on turns with tool calls, so one text-only turn whose output never fit the format slipped past unnoticed.

A turn in the TypeScript SDK's streaming beta tool runner that stops with `schema_enforcement_failed` produced output that never matched the schema. Raise it as an error regardless of whether the turn holds a tool call, and keep it out of the retry path. The comparison casts `stop_reason` to `string`:

```typescript
class TruncatedToolInput extends Error {}

const message = await messageStream.finalMessage();
if ((message.stop_reason as string) === "schema_enforcement_failed") {
  throw new TruncatedToolInput("output never matched the schema");
}
```

The surrounding `catch` should rethrow on `err instanceof TruncatedToolInput` instead of building a new runner. On `@anthropic-ai/sdk` releases before 0.121.0, the runner would otherwise execute that turn's tools anyway.